`project_id` and `project_number` are different values, and Google Cloud customer-owned storage for Enterprise Frontier Safeguards (beta) uses each in its own place. When registering through the Admin API, `provider_config.project_number` expects the number as a string, such as `"123456789012"`; a project ID there is refused. The Claude Console asks for the project ID when you download the Terraform file. The `terraform apply` command receives both:

```bash
terraform apply \
  -var "project_id=acme-claude-storage" \
  -var "project_number=123456789012" \
  -var "organization_id=8a3f2c1e-5b7d-4e9a-a1c6-2f4e8d0b7c35" \
  -var "bucket_name=acme-claude-retention" \
  -var "region=us-east5"
```